**How Claude learns that concurrent work failed**

Suppose you keep working in Claude Code while a delegated task runs alongside you, and that task hits a usage limit or keeps receiving server errors until its run ends. Claude finds out through a message that identifies which API error occurred and carries the worker's last output, and the worker's status becomes failed. This is how Claude Code handles API errors for a background subagent, as opposed to a foreground subagent that blocks the conversation until it completes.